**`disableDirectMcpSkills`**

`disableDirectMcpSkills` is a Claude Code setting that turns skills from MCP servers on or off for an organization. It covers MCP servers other than connectors. The key has `Managed` scope, meaning it belongs only in the settings the organization deploys. It cannot go in a developer's `~/.claude/settings.json` or in a project's `.claude/settings.json` or `.claude/settings.local.json`.